**Q: I built a custom role in Claude Enterprise, assigned it to a group, and added my team. Nothing changed for them. What did I miss?**

Most likely their member role hasn't been changed yet. In Claude Enterprise, custom role capabilities take effect only for members whose role is set to "Custom." Anyone who still has the User, Admin, or Owner role gets permissions directly from that role, and custom roles aren't the source of their access, even if they sit in a group with one assigned.

Check each person's role under Organization settings > Members. Before changing it to "Custom," finish your role and group setup, since members moved early lose access to all governed features. Switching an Owner or Admin to "Custom" also removes their Owner or Admin access.